An architecture firm runs two agent deployments. One handles all drawing-check jobs inside a single Go process. The other launches a fresh container for every job. The developer asks why only the second needs extra wiring for the token that arrives with each job.

That token is the work-item `secret` in Claude Managed Agents self-hosted sandboxes: a per-session credential from Anthropic that posts the session's events and accesses its memory stores. The in-process worker takes it from the work item automatically.

In the sandbox-per-session pattern, delivery is the firm's job. Forward the value into that session's container as `ANTHROPIC_WORK_SECRET`, which `HandleItem()` (the call that services one already-claimed work item) falls back to. Alternatively, pass it explicitly as `WorkSecret` in Go, `work_secret=` in Python, or `workSecret` in TypeScript.

Only the sandbox serving that session should receive it. Images, shared volumes, and logs are off limits.